An analyst at a sequencing core facility has just cleaned a client's dataset. The run finished without errors, yet he wants some way to judge whether the cells that were removed were the right ones before handing anything over.

In Anthropic's bio-research plugin, the single-cell-rna-qc skill tells Claude to always review the before and after plots from single-cell RNA-seq quality control (QC), to ensure the filtering makes biological sense. The `scripts/qc_analysis.py` pipeline writes three images for this, by default into `<input_basename>_qc_results/`. `qc_metrics_before_filtering.png` shows the data before filtering, `qc_filtering_thresholds.png` overlays the outlier thresholds, and `qc_metrics_after_filtering.png` shows the quality metrics afterward. When outputs are copied for a user, the skill says to copy individual files, not the whole directory, so that each can be previewed directly.